`allowed_hosts` lists the hosts permitted under `limited` networking in a Claude Managed Agents environment. A bare hostname matches only that exact host, so `example.com` does not match `www.example.com`. The wildcard form `*.example.com` matches every subdomain of `example.com`, but not `example.com` itself. This JSON block permits the bare host and no subdomains:

```json
{"networking": {"type": "limited", "allowed_hosts": ["example.com"]}}
```